From about 4,520 input tokens down to about 4,110: that is the change in definition overhead for Claude computer use on supported models other than Claude Sonnet 5 when one member tool is switched off. On Claude Sonnet 5 the same saving of about 410 tokens comes off about 4,590. Since the figures are approximate, estimate ahead with the token counting endpoint and read the exact number from the response `usage`. The member is `zoom`, disabled through `configs` on `computer_toolset_20260801`.